**Pull request feedback: a Claude Opus 4.7 refactoring agent set to `max`**

A teammate submitted these Messages API settings for an agent that refactors a codebase through repeated tool calls:

```json
{
  "model": "claude-opus-4-7",
  "max_tokens": 4096,
  "output_config": {"effort": "max"}
}
```

`effort` sets how many tokens Claude spends, and `max_tokens` limits the output.

**Comment on `effort`.** Routine refactoring doesn't justify `max`. Claude Opus 4.7 should run at `max` only for frontier problems, because most workloads pay significantly more for relatively small quality gains, and some structured-output or less intelligence-sensitive tasks suffer from overthinking. The recommended starting point for coding and agentic work on this model is `xhigh`. The same level suits exploratory tasks such as repeated tool calling, detailed web search and knowledge-base search. Budget for meaningfully more tokens than `high` would use.

**Comment on `max_tokens`.** A limit of 4096 is too small for either level. At `xhigh` or `max`, Claude Opus 4.7 needs a large limit so that it has room to think and act across subagents and tool calls. A reasonable default is to begin at 64k tokens and tune from there.

**Comment on expected behavior.** Effort shapes the tool calls themselves as well as the text around them. At higher levels, Claude might make more calls, explain its plan before acting, summarize its changes in detail and write more comprehensive code comments. If someone lowers the setting later, the agent will tend to merge operations into fewer calls, make fewer calls overall, skip the preamble and confirm completion tersely.

Suggested revision:

```json
{
  "model": "claude-opus-4-7",
  "max_tokens": 64000,
  "output_config": {"effort": "xhigh"}
}
```